**Anthropic CLI: the version 2 migration guide**

The migration guide for the Anthropic CLI is the set of instructions to follow when upgrading the command-line tool to version 2. The CLI is the project kept in the `anthropics/anthropic-cli` repository, but the guide itself is published in the Claude API docs. Someone with an earlier version of the Anthropic CLI who wants version 2 performs the upgrade by working through that migration guide.